**Claude Fable 5.2 thinking blocks and accounts**

Thinking blocks from Claude Fable 5.2 depend on the account that produced them. If a Messages API request contains Claude Fable 5.2 thinking blocks that came from another account, the API drops them. This matters to systems that store conversations and replay them later. Each stored conversation should be replayed through the account where it originated, or through an account linked to that one.